`run_team`, in the Claude Cookbook's Python notebook on multi-agent latency, sets up the shared state for one run. It builds a single `Hub` (inboxes, status, tool-call counts and the log) and a single `TeamClock(budget)` that the lead and all helpers share. The clock line is shown only when latency pressure or a budget is requested. While the team works, a progress line prints every `PROGRESS_EVERY` seconds. The result holds the answer, the wall-clock seconds, per-agent tool-call counts and the full log.

```python
hub, clock = Hub(), TeamClock(budget)  # one clock, and one budget, for the whole team
hub.register("lead")
show_clock = latency_pressure or budget is not None
```